A game studio translates item descriptions in bulk with the Claude API. All requests begin with the same long glossary, cached through prompt caching, and go out together as one overnight job. The developer budgeted for nearly every request reading the glossary from cache, but the usage numbers show fewer cache reads than planned.

The job uses batch processing, the asynchronous mode, and cache hits inside a concurrent batch are best-effort. They are not guaranteed, so a shortfall need not mean the caching setup is broken.

Batching still pays here. The 50% batch discount covers every token in the request, including cache reads and cache writes, so it applies whether or not a given request hits the cache. The studio should keep caching on and base its forecast on the cache reads it measures in real batches, without assuming a hit for every request.